**Our worker hangs forever after deleting a Claude Managed Agents session. It's blocked on a final `workflow_run` event. Did we drop it?**

You didn't lose it, because it is never sent. In Claude Managed Agents (beta), when a delete succeeds on a session with open workflow runs, no `workflow_run` event reports the end of those runs, so remove that wait from the worker. Archiving with a run open has its own side effect: if the archive succeeds, it ends the run. Either call might instead return a 400 error while a run is open, even on an `idle` session. The safer order is to send a `user.message` asking the agent to stop its runs, or wait for each to end, and delete once the session is `idle`.